**Finding global blocklist changes for desktop extensions**

Desktop extensions can be placed on a global blocklist and later taken off it, and the Claude Compliance API activity feed (`GET /v1/compliance/activities`) records each move along with the extension's DXT extension ID in the `extension_id` field. Placing an extension on the list produces a `desktop_extension_blocklisted` activity. Lifting the block produces `desktop_extension_unblocked`. Changes to a single organization's allowlist are separate events with their own types, `desktop_extension_allowlisted` and `desktop_extension_removed_from_allowlist`.